**Claude Desktop returns HTTP 401 and complains about expired credentials. We don't use the in-app Google button at all. What do I check for Claude Models on Google Cloud (Anthropic managed)?**

The check depends on how Claude Desktop on 3P gets its Google credentials. For an HTTP 401, or for missing or expired credentials, find your method:

- **gcloud sign-in** (the user's own account through the gcloud CLI): confirm that the user's sign-in is current.
- **Helper script** (your tooling that supplies Google access tokens): confirm that the token it prints is current.
- **Credentials file** (a Google credentials file distributed to devices): confirm that the credential is still valid, whether the file holds it directly or points to it.